**What's actually involved in running an agent team in Claude Code? I went looking and it doesn't seem to be on.**

Agent teams in Claude Code are experimental and disabled by default, which would explain why you don't see them active. An agent team is a group of coordinated sessions managed by a lead, with messaging between the agents. Orchestrating one involves setting up the lead and its teammates, assigning tasks, and reviewing the work they produce.

Teammates message each other directly, and they share a task list when they have the Task tools. Agent teams don't isolate teammates in worktrees (separate git checkouts), so partition the work to give each teammate a different set of files.